A technical writer preparing an internal briefing on the Model Context Protocol (MCP) wants to tell her readers which documents to expect from the practitioners who study large-scale deployments, and roughly when.

The charter of the MCP Enterprise Interest Group (Enterprise IG) lists four discussion outputs, each with the status Planned. The Enterprise Pain Points Catalog targets Q2 2026, with Raghu Chandra as champion. Three more target Q3 2026: Healthcare & Compliance Use Cases (PHI, BAA), championed by Aman s; Enterprise Auth Requirements, meant as input to the Authorization IG; and a Gateway Deployment Patterns Document. The champion for the last two is listed as TBD. PHI stands for protected health information and BAA for business associate agreement.

Her briefing should call these target dates and note that an Interest Group's outputs are not binding deliverables.